A warehouse software vendor sends its Claude API traffic through an in-house HTTP wrapper with a hand-kept list of opt-in flags. Its developer is adding automatic memory cleanup to an inventory agent and needs to know which flags belong on that list.

The cleanup feature is dreams, part of Claude Managed Agents and in research preview. A dream reads a memory store and past session transcripts and writes a reorganized store. The opt-in flags are beta headers, which give access to experimental features and new model capabilities before these join the standard API. Two are listed as required for dreams:

- `managed-agents-2026-04-01`
- `dreaming-2026-04-21`

The dream endpoints require the second, and session calls use the first. If the wrapper also reviews or deletes the output store, those memory store calls use `agent-memory-2026-07-22`.